A delay of a minute, sometimes longer, can separate the creation of an end customer's user profile from its arrival at Google Cloud. Platforms that use Enterprise Frontier Safeguards (EFS, beta) with Claude Models on Google Cloud (Google managed) should keep this lag in mind while diagnosing a failed early request. The check to make is whether the profile named on the request is active, and the error that prompts it is `storage_not_approved`.